**Q: My understanding is that Anthropic's commerce agent blueprint is just one sample chatbot for retail stores. Is that right?**

A: No, it is broader on both counts. Anthropic's blueprint for building commerce agents on Claude includes reference implementations of two agents. The shopping agent serves customers inside a company's app or website, and the merchant agent supports the people running the store. Retail is only one of four kinds of platform covered: the reference implementations also target travel, telecom and ticketing platforms. Alongside them, the blueprint includes a Claude Code plugin to help a team get started.